Last quarter, a pharmacy chain's refill chatbot on the Claude API got a "faster" setup that nobody trusts, because the developer decided what counted as a win while staring at the numbers. She now wants to weigh many latency changes on her eval and have the outcome believed.

The method that fits is a measured latency search, which compares many speed-ups against the current setup on an eval. Its first discipline is about order. The decision rules and the plan go into the report file before the first comparison is run. Each stage's results are then written down before the next stage's results are read. Together these steps ensure that no rule is picked after its result is visible.

Rules are allowed to change. When she alters one partway through, the report shows the reason beside the changed rule.